**Can I control how the grader writes its feedback?**

My Outcomes grader in Claude Managed Agents returns long paragraphs, and I'd love something the writing agent can work through quickly. What format do people use?

You control it through the rubric, and it matters because the grader's explanation is the writer agent's only signal. The Claude Cookbook's example for Outcomes (beta), which grades a research brief on seven topics plus its citations, mandates this shape:

```
Coverage N/7. Citations M/K verified.
- Item 3 Utilization breakeven - MISSING. <what's missing>
- [n] domain - REASON. <what's wrong and what to do>
```

The first line is the score. Next comes one bullet per failed coverage item, naming the item and the bar it missed. Last comes one bullet per failed citation. Every bullet is limited to one sentence.